"Only stated dates are facts" is the principle behind one instruction for writing a drug competitive map: projected launch timing, and any other projection, must be marked as an estimate with its basis explained. A related instruction covers findings that have no source, which are to be omitted or listed in Gaps as unverified and not asserted as true. Claude is given both in the synthesis phase of the asset-comps workflow, kept in the `anthropics/life-sciences` GitHub repository.